**One Run of marketing-monday, in Order**

The marketing-monday skill, part of Anthropic's Small Business plugin, is described as the growth twin of the Monday brief. A run chains the `growth-pulse` and `review-reputation` skills, adds a web-native competitor scan, and merges the results.

**Step 1: `growth-pulse`, covering the last 7 days by default.** Claude is instructed to pull every connector in one parallel batch. The output is five views: channel trend, funnel conversion, campaign return, product performance, and sentiment. Each has a status, and anything missing is marked "n/a" rather than silently dropped. No approval gate applies, since the skill treats reading data as not approval-worthy.

**Step 2: `review-reputation`, covering the last 90 days by default.** The inputs are public reviews, PayPal disputes, HubSpot tickets, complaint-language email threads, and pasted or exported reviews when nothing reads them directly. The step produces three to five themes with verbatim quotes, the reviews needing a reply, and the customers who have gone quiet. Themes and rating direction move into the brief, while drafted replies wait in a separate approval queue.

**Step 3: the competitor scan, covering the time since the last run by default.** This leg runs inline and needs no connector. It uses the owner's saved watchlist, or asks for three or four names the first time and saves them. It checks competitors' sites and pricing pages, social and ad activity, job postings, and press, and adds HubSpot win-loss notes when HubSpot is connected.

**Step 4: the merge.** The three inputs become one page rather than three reports handed over intact.